**Four organizations, four answers: who can receive organization webhooks**

Suppose four organizations on the Claude API each want Anthropic to call a URL when something changes on their account. The feature for this is organization webhooks, a beta (header `webhooks-2026-10-07`) that covers user profiles, customer-managed encryption keys (CMEK), and customer-owned storage. Delivery of the user profile events isn't live. Access rules are checked in order, and the first match decides.

**Organization A can use CMEK and doesn't have HIPAA readiness enabled.** It has organization webhooks already. It can subscribe to encryption key events, which report that its key management service (KMS) keeps refusing a key or that the key works again.

**Organization B can use CMEK and has HIPAA readiness enabled.** HIPAA readiness comes first in the order, so B can't use organization webhooks. Its CMEK eligibility changes nothing.

**Organization C has only customer-owned storage, without HIPAA readiness.** The storage events would suit it: they signal that a bucket failed Anthropic's daily check or passed it again. Storage alone doesn't switch the feature on, though. C has to request access from its Anthropic account team.

**Organization D has none of these.** It takes the same route as C. Until the feature is on, both get a `404` from their requests.

An organization with access manages endpoints through the Admin API under `/v1/organizations/webhooks`, or in the Claude Console for some event types. Each endpoint gets the event types named in its `enabled_events` field, which is set when the endpoint is created or updated. The API reference for creating an endpoint lists further event types under that field.